**Safety in the Design of Claude's Memory Feature**

Memory is the Claude app feature that lets Claude retain a user's projects and preferences across conversations. At its launch on September 11, 2025, Anthropic stated that memory brings new safety considerations. The company's response had several parts.

The first was scope and pace. Anthropic said it had built memory to be useful in work settings while avoiding sensitive conversations and topics. It released the feature in phases, starting with teams at work, and committed to further evaluation and testing across the different ways people use Claude before widening availability.

A second part was separation. For users who work with projects, each project gets its own memory, so product launch planning stays apart from client work and confidential discussions stay apart from general operations. Anthropic calls these boundaries a safety guardrail that keeps sensitive conversations contained.

Choice is the third part. Memory is fully optional, and granular controls let users manage what Claude remembers. Enterprise admins can switch it off for their whole organization at any time.

The fourth was testing before expansion. Ahead of the October 2025 rollout to Pro and Max plans, Anthropic carried out safety testing, which it described as extensive, on sensitive wellbeing-related topics and edge cases. It examined three risks among others: that memory could reinforce harmful patterns in conversations, that it could lead to over-accommodation, and that it could enable attempts to bypass Anthropic's safeguards. Anthropic reported finding areas where Claude's responses needed refinement and making targeted adjustments to how memory functions.